**I assumed a broken zip would make the marketplace validation call fail with an error status. My script treats any successful response as a pass. Is that safe?**

It isn't. Validate Plugin Marketplace Archive, in the Plugins API for Claude Enterprise organizations, does not refuse an archive that it cannot read as a marketplace. It answers with a report in which `valid` is `false`, so your script has to read that field.

The report from `POST /v1/organizations/plugin_marketplaces/validate_archive` covers three things: whether `marketplace.json` is well-formed, which plugins a synchronization into claude.ai would skip and why, and which plugins have warnings. Malformed requests are a different case and do get error statuses: a file part without a filename is a 400, and an archive over 32 MB is a 413.